**Just checking: do our team members' names and emails get encrypted with our key under CMEK?**

They don't. With customer-managed encryption keys (CMEK) on Claude Platform, account data for users in your organization stays encrypted with Anthropic's key. That account data includes names, email addresses and profile pictures.

While you're listing exceptions, add preserved records. Anthropic can preserve specific records in three narrow cases, and those preserved records are likewise encrypted with Anthropic's key instead of yours. Neither category moves under your key when you set up CMEK.